**File output rules for memory `view`**

`view` on a file path in the Claude API memory tool should return a header and numbered lines:

```text
Here's the content of /memories/notes.txt with line numbers:
     1	Hello World
     2	This is line two
```

Numbering starts at 1. Each number fills a 6-character field, right-aligned with spaces, and a tab separates it from the content. For a file of more than 999,999 lines, the handler should return "File {path} exceeds maximum line limit of 999,999 lines." These strings are the recommended ones for your client-side handler.